With prerequisites in place and `cma-values.yaml` written, the developer of a marathon-training planner can't find where the chart lives or which version to request. The chart is `cma-sandboxes`, Anthropic's Helm chart for running one sandbox per Claude Managed Agents (beta) session, and it installs from an OCI address:

```bash
helm install cma \
  oci://us-docker.pkg.dev/anthropic-public-registry/sandboxes/charts/cma-sandboxes \
  --version 0.1.2 \
  --namespace cma \
  -f cma-values.yaml \
  --wait
```

One step follows the command: run the preflight check described in the install guide. That guide is `sandboxes/kubernetes/README.md` in the `anthropics/anthropic-cli` repository on GitHub. It's the place to return to later as well, since it covers setup for each kind of cluster, settings that depend on the cluster, upgrades, key rotation, and removal.